`params`, the per-request dict of `messages.batches.create()`, still forwards `temperature`, `top_p` and `top_k` at runtime in the `anthropic` Python SDK 1.x. The keys were dropped from its TypedDict, so a type checker flags them, but no exception is raised by the SDK. A batch request keeps such a key in `params`, rather than using `extra_body`, when the code depends on the setting, pins a Claude model that accepts it and sends API version `2023-06-01`.

```python
params = {
    "model": "claude-sonnet-4-6",
    "max_tokens": 256,
    "messages": [{"role": "user", "content": "Name three rivers."}],
    "temperature": 0.2,  # flagged by type checkers, still forwarded
}
```